**GitHub account requirements for moving an organization policy**

Holding the Owner role in a Claude organization is not enough, by itself, to point a github.com organization's Claude Approvals policy at a different repository. The Owner needs a GitHub account connected in the browser, with membership in the GitHub organization that the policy covers. A second membership is needed if the destination repository belongs to another github.com organization, in which case the account has to be in both. With those conditions met, the Owner can pick the new **Config repository**.